**Choosing the version and beta values for a cleanup job**

An operations contractor named Oleg has inherited a nightly job that should clear out stale stored logins. The URL is right, but the previous author left the two header values blank with a note saying "fill in later".

The job calls the Claude API's Delete a Credential endpoint, a beta endpoint that removes a credential from a vault. Anthropic's example requests for it send this pair of headers:

```bash
-H 'anthropic-version: 2026-10-21' \
-H 'anthropic-beta: managed-agents-2026-04-01'
```

The same two values appear in the examples for `api.anthropic.com`, for Claude Platform on AWS and for Google Cloud (Anthropic managed). Oleg copies `managed-agents-2026-04-01` into the beta header and `2026-10-21` into the version header, so that his `DELETE /v1/vaults/{vault_id}/credentials/{credential_id}` request matches those examples.